**Q: Deriving chat cursors from our own index**

We index every chat ID locally, so I figured we could generate `before_id` ourselves and skip storing cursors. The Claude Compliance API chat endpoints reject it, though. Is there an encoding to apply?

**A:** Don't generate them at all. Cursors are opaque strings and should never be constructed from object IDs. On the chat and chat message endpoints, an `after_id` or `before_id` that can't be decoded returns a 400 `invalid_request_error` whose message names the offending parameter, for example:

```text
Invalid pagination cursor for 'after_id'
```

Store the `first_id` or `last_id` that the previous page returned, and send that value exactly as received. Stop requesting pages when `has_more` is `false`.